**Closing a pilot with one Python call**

The pilot went well, and a Claude Enterprise admin now wants one plugin marked `required` across the organization. Doing so detaches the plugin from its marketplace's default installation setting until the organization-wide setting is later removed. The key needs the `write:plugins` scope. In Python, the Plugins API method for this is `client.organization.plugins.installation_settings.update`, and its result confirms the plugin and the value:

```python
client = anthropic.Anthropic()

setting = client.organization.plugins.installation_settings.update(
    "organization",
    plugin_id="plugin_01Hq3vX8kZcN2mB7pR4tY9wL",
    installation_preference="required",
)

print(setting.plugin_id, setting.installation_preference)
```